**New to Kubernetes here. My pod starts cleanly, then dies with "file not found" when it first talks to Claude. I'm using federated credentials. Which file does it want?**

It wants the JWT that `ANTHROPIC_IDENTITY_TOKEN_FILE` points to. Under Workload Identity Federation, the Anthropic SDK reads your identity provider's token from that path and exchanges it for a short-lived Anthropic token. The SDK opens the file lazily, at exchange time, which is why a nonexistent path goes unnoticed during startup and surfaces on the first request. Check two things. First, confirm that the projected-token volume is mounted in the container. Second, confirm that the variable matches the mounted file's path, for example `/var/run/secrets/anthropic.com/token`.